A QA engineer at a travel-booking company has been copying page text into prompts by hand and then clicking whatever Claude suggests. She would rather have Claude operate a real browser through the checkout flow.

The Anthropic Python SDK has a browser toolset for this job. She subclasses `BetaAbstractBrowserToolset20260801`, or its async twin if her test harness is asynchronous, and the subclass drives the browser. The toolset has its own options, policies and result types, plus guidance on running one safely, which she should read first.

It is a runnable toolset, so `runner.add_tools()` and `runner.remove_tools()` can't add or remove it mid-run. A runner from `client.beta.messages.tool_runner()`, the beta helper that calls tools automatically, keeps the toolsets it was created with. When the toolset reports a failure by raising `ToolError`, only the error's text blocks are sent to the model.